Every Friday, Dmitri runs a hand-written script that wipes leftovers from the machines where his team's Slack sessions with Claude execute. He'd like the cleanup to happen as each session finishes.

For Claude Tag sessions in a self-hosted environment, he can start a runner with this flag:

```
--remove-session-state
```

A session can leave files such as its local transcript, a copy of Claude's memory, uploaded files, and repository clones. With the flag, the runner deletes most of them when the session ends.

Dmitri shouldn't retire the script entirely. The flag leaves the copy of memory and the repository clones that the runner reuses, and deleting Anthropic's copy of the session doesn't remove them either. He deletes those himself, and gives each session its own fresh container to keep later sessions from reading them.